**How extra MCP servers still reach a 3P user**

An administrator of Claude Desktop on third-party (3P) might assume that users have no way to bring in remote MCP servers, since the app's settings offer no such option and `.mcpb` desktop extension files can't be installed by users. That assumption misses two paths. User-installed plugins may carry remote servers inside them. Code sessions may also pick up servers from Claude Code's configuration: entries in `~/.claude.json`, entries in a project's `.mcp.json`, or servers added with `claude mcp add`.